Arm 1 contributes a number the team already has. In the three-arm protocol, the eval experiment for migrating a Claude API integration to preserved thinking, this arm stands for today's harness (the request-building code) and takes the eval's existing score without running anything again. A condition is attached. On models with preserved thinking, such as Claude Fable 5.1, a prefix check compares each replayed `thinking` block with the conversation sent and can fail the request. Arm 1's score is a clean baseline only when the earlier runs received no 400 errors from that check.